Suppose a genealogy site transcribes old letters with Claude Opus 5.5 on Claude Platform on AWS, using 10 million base input tokens and 2 million output tokens, and has negotiated 10 percent off. Its developer wants to predict the quantity on the bill.

The bill counts Claude Consumption Units (CCUs), and Anthropic computes them in three steps, here and on Claude in Microsoft Foundry:

1. Rate the tokens in USD at standard per-model, per-feature rates, the same as standard model pricing. Opus 5.5 costs $4 per million input tokens and $20 per million output tokens, which gives $40 + $40 = $80.
2. Apply the negotiated discount: $72.
3. Convert at $0.01 USD per CCU: 7,200 CCUs.

Undiscounted, the count would be 8,000. The discount appears as fewer CCUs metered, and the price of one CCU stays at $0.01.